A grant reviewer challenges an academic team: what if the treatment works less well than assumed, or patients vary more? Anthropic's clinical-trial-protocol skill anticipates the question with a sensitivity analyses paragraph in protocol Section 9.2, meant to assess the robustness of the sample size. Claude recalculates N per arm under three alternative scenarios:

- a 20% lower effect size (X * 0.8), stating whether the study is still adequately powered
- a 20% higher effect size (X * 1.2), stating the increased power
- a 20% higher standard deviation (Y * 1.2), stating the impact on power

The template's conclusion says the proposed sample size is robust to moderate deviations from assumptions. It also warns that the study may be underpowered or overpowered if the actual effect size or variance differs substantially from what was assumed.